**`sshConfigs` defined in both Claude Code managed settings and the Claude Desktop config. Which list do users see?**

Both. The Claude Desktop environment picker shows the SSH connections from Claude Code's managed settings together with those in your Claude Desktop configuration. A conflict arises only when two connections share an `id`, and in that case the picker shows the Claude Desktop one. So if each place defines a connection with the `id` `build01`, users see the version from the Claude Desktop configuration, while connections with different `id` values all appear. This rule covers Claude Code's managed settings; a connection with the same `id` in a user's own Claude Code settings replaces the managed one.